**Our owner just raised the limit that stopped Claude halfway through my request in Slack. Do I need to start over in a new thread?**

A new thread isn't needed. Go back to the same Slack thread and mention Claude there to retry. That step applies to all three usage caps in Claude Tag: the Claude Tag spend limit, your individual extra usage limit, and the organization's extra usage limit. It's also what you do when nobody raised an extra usage limit and you waited for the next usage period to reset it. Each of the three limit messages asks for this in its last sentence, which ends with "mention me to retry."